**Handling settings hook events such as `Stop` from a Claude Code mod**

Events like `Stop` and `PreToolUse`, which hooks configured in Claude Code settings files react to, can be handled from a mod as well. When registering the handler with `on(eventName, handler)`, put `classic.` in front of the event's name, giving `classic.Stop` or `classic.PreToolUse`. Be aware that an installed mod's handlers for these events are skipped by the built-in guard by default if the machine is managed or the login is Team or Enterprise.